# How files are located, labeled and shared under the internal-investigation skill

This guide concerns the internal-investigation skill in the employment-legal plugin from Anthropic's claude-for-legal repository.

1. **Reach the skill through a command.** It is marked `user-invocable: false`, so it cannot be run directly. Use /investigation-open, /investigation-add, /investigation-query, /investigation-memo or /investigation-summary, each of which loads it.

2. **Know your matter workspace setting.** Claude is told to check `## Matter workspaces` in the practice-level CLAUDE.md. In-house users have `Enabled` set to `✗` by default, in which case practice-level context is used and the matter machinery stays invisible.

3. **Pick a matter if asked.** With workspaces enabled and no active matter, Claude asks which matter the work is for. Either say `practice-level` or run:

```
/employment-legal:matter-workspace switch <slug>
```

4. **Find the outputs.** For an active matter, Claude loads its `matter.md` for context and overrides and writes to `~/.claude/plugins/config/claude-for-legal/employment-legal/matters/<matter-slug>/`. Files from another matter are off limits unless `Cross-matter context` is `on`.

5. **Expect a header on everything.** Each file, log, memo and summary begins with the work-product header stored under `## Outputs` in `~/.claude/plugins/config/claude-for-legal/employment-legal/CLAUDE.md`. The header varies with the user's role. The escalation table and any investigation protocols are read from the same file.

6. **Share deliberately.** Log entries, memo drafts, audience summaries and document notes carry the privilege and confidentiality status of the investigation itself. The skill warns that sending them beyond the privilege circle can waive privilege over the entire investigation, for example by forwarding to non-attorneys outside the investigation team, cc'ing HR without scoping, or handing them to the business side.